A short command from a user can start an elaborate workflow with several steps when the work is divided between two sides. In the Model Context Protocol (MCP), the server defines the logic of what to ask, and the client together with Claude carries it out. This split between server-side definition and execution by the client and Claude is how the MCP prompt system is designed.